Pursuit's plugin for Claude, aimed at go-to-market teams that sell to the public sector, includes several tools with research in their names: `run-research`, `research-column` and `list-entity-research`. Its tool list in the Claude marketplace also contains `preview-signals`, `run-play`, `radar-action` and `create-worksheet`. All seven are part of the 24 tools that the plugin lists.